A team runs a voice assistant for hotel front desks on the Claude API. Their test script scores only whether each reply is correct. After a prompt rewrite the score held steady, yet staff complained that answers felt long and slow, and a few stopped mid-sentence.

An eval (a set of inputs, a way to run the app on each, and a way to grade each output) can record more than quality. The runner, usually a plain Python script, can log side-channel metrics on every case: output length in words or tokens, tool-call count, whether the model refused, whether it hit `max_tokens`, format adherence if the output is structured, cost and latency.

For the hotel assistant, logging length, latency and `max_tokens` hits beside the quality grade puts each of those complaints into per-case numbers.